The `customer-inquiry-intake` skill, part of Anthropic's Claude for Manufacturing plugin, marks an inquiry as stale when a customer has not replied within a set interval, and it defines the label narrowly: "Stale is a visibility change, never a status change." The skill does not cancel, decline, close or no-bid an inquiry because the customer went quiet. The inquiry stays open with its provisional score and open questions intact, and the decision remains the estimator's.